**The Mastodon Posts Skills plugin shows "Verified" in the Claude marketplace. That means Anthropic checked who the developer is, right?**

Yes. Verified is a developer tier in the Claude marketplace, and the marketplace explains it this way: "Verified plugins come from developers whose identity Anthropic has verified." The Mastodon Posts Skills - Automations.app plugin holds that tier, and its maker is listed as Automations.app. As worded, the label is a statement about the identity of the developer behind the plugin. The plugin itself is Automations.app's work, a set of 12 Mastodon Agent Skills for organic fediverse posting, and the Verified tier appears on its listing next to the "Made by Automations.app" line.